**An app that might be asked how much medicine to give**

Users of an application built on the Claude API may type a question about a medicine dose. To prepare for that, the developer first checks which model the app calls, then pastes Anthropic's matching text into the system prompt word for word. An app running on Claude Sonnet 5.6 takes the Claude Sonnet 5.6 text, while an app on Claude Opus 5.6 or Claude Fable 5.2 takes the text for that model. This model-specific text is called the medication dosing block.